**How does Claude wait for a background job? Does it just poll?**

With async tools in the Claude API, where a slow call gets a "still running" result first and its output later, you give Claude the wait tool. Lacking it, Claude's only choices would be checking on the work over and over or ending its turn with nothing to report. On a model that supports async tools, declare it in `tools`:

```json
{ "type": "wait_20261101", "name": "wait", "max_wait_seconds": 600 }
```

Note who enforces `max_wait_seconds`. The API passes the number along to Claude but never applies it. Your application is the one that has to stop waiting when the limit is reached.